**Local work continues while the remote link is down**

Your Claude Code session on the machine goes on working when a resumed conversation can't regain its phone or browser connection; only Remote Control is missing. To try the connection again, type `/remote-control` at the prompt. To get a brand-new Remote Control session instead, launch from the shell:

```bash
claude --remote-control
```

These are the two responses to "Couldn't reconnect to your Remote Control session".